`print_classification` is the tool the Claude Cookbook's JSON extraction recipe (April 3, 2024, Python) uses to return text classification as JSON. Its `input_schema` requires one property, a `categories` array. Every item in that array is an object with a required `name` string and a required `score` number, described as ranging from 0.0 to 1.0.

```python
tools = [{
    "name": "print_classification",
    "description": "Prints the classification results.",
    "input_schema": {
        "type": "object",
        "properties": {
            "categories": {
                "type": "array",
                "items": {
                    "type": "object",
                    "properties": {
                        "name": {"type": "string", "description": "The category name."},
                        "score": {"type": "number", "description": "The classification score for the category, ranging from 0.0 to 1.0."},
                    },
                    "required": ["name", "score"],
                },
            }
        },
        "required": ["categories"],
    },
}]
```